Once a document has been split into `chunks` and those chunks have been converted to numerical `embeddings`, both need to be kept somewhere searchable, each embedding next to the text that produced it. The Claude Academy course "Building with the Claude API" handles this in the third step of its Python RAG (retrieval-augmented generation) example by creating a vector store with `VectorIndex()` and filling it with `store.add_vector`.

```python
store = VectorIndex()

for embedding, chunk in zip(embeddings, chunks):
    store.add_vector(embedding, {"content": chunk})
```